**Q: Which error codes are specific to the Claude API call that validates a plugin marketplace zip?**

Validate Plugin Marketplace Archive (`POST /v1/organizations/plugin_marketplaces/validate_archive`) has two error codes of its own:

- `unsupported_charset`, with HTTP status 400
- `sandbox_egress_restricted`, with HTTP status 403

The endpoint checks whether a plugin marketplace, uploaded as a `.zip`, would synchronize into claude.ai, without connecting or storing it. The general Claude API HTTP errors can come back from it too. An archive that can't be read as a marketplace isn't refused with an error: you get a report with `valid: false`. The endpoint is part of the Plugins API, which is available only to Claude Enterprise organizations. Claude Platform (Claude Console) organizations and organizations with HIPAA readiness enabled can't use it.